**I'm adding a `vault_credential.refresh_failed` case to our existing Managed Agents webhook handler. Deploying the code is all it takes, right? Anthropic sends everything to the URL anyway.**

Deploying the code isn't enough, because Anthropic doesn't send everything. Subscriptions for Managed Agents webhooks are set per `data.type`, the payload field that names the event, and an endpoint receives only the types it is subscribed to. If yours is subscribed only to `session.status_idled`, no `vault_credential.refresh_failed` event reaches it, and your new case never runs.

The endpoint has to be subscribed to `vault_credential.refresh_failed` as well. Endpoints are managed in the Console under Manage -> Webhooks, as there is no programmatic endpoint-management API yet.